**Question: A POST from Anthropic just hit my server about a Managed Agents session. How do I prove it's genuine and get an object I can work with?**

One SDK call covers both needs. In the Python SDK, `client.beta.webhooks.unwrap()` (under the `beta` namespace) checks the HMAC signature on the Managed Agents webhook and returns the parsed event. Give it two inputs exactly as they arrived: the raw request body and the request headers.

```python
import anthropic
from flask import Flask, request

client = anthropic.Anthropic()  # reads ANTHROPIC_WEBHOOK_SIGNING_KEY from env
app = Flask(__name__)

# inside the POST route:
event = client.beta.webhooks.unwrap(
    request.get_data(as_text=True),
    headers=dict(request.headers),
)
```

Leave the headers unfiltered and unrenamed, and don't parse the body first, because re-serialized JSON fails the check. For another language, find that SDK's `beta.webhooks.unwrap` binding instead of writing your own verification.